**AirOps for Claude: questions and answers**

*Where is the AirOps plugin listed?*
It is listed in the plugins area of the Claude marketplace on claude.com, under the name AirOps.

*How does the listing present it?*
Its tagline reads "Craft content that wins AI search". According to the listing, the plugin lets users access their AirOps workspaces, Brand Kits and AEO analytics.

*How many tools does it have, and in what order are they listed?*
There are twelve:

1. `list_workspaces`
2. `list_brand_kits`
3. `get_brand_kit`
4. `list_brand_kit_competitors`
5. `list_personas`
6. `list_topics`
7. `list_aeo_prompts`
8. `get_prompt_answers`
9. `query_analytics`
10. `list_pages`
11. `get_page_details`
12. `get_page_prompts`

*Which tools concern prompts and analytics?*
Items seven to nine form that group: `list_aeo_prompts`, `get_prompt_answers` and `query_analytics`. Of all twelve names, `list_aeo_prompts` is the only one containing the abbreviation AEO, and `query_analytics` is the only one containing the word analytics.

*Which tools concern pages?*
The final three do: `list_pages`, `get_page_details` and `get_page_prompts`.

*What do the first six tools cover?*
One is named for workspaces and three for Brand Kits, including one for Brand Kit competitors. The remaining two are named for personas and topics.